A microbiologist opens a new chat with Claude every morning and pastes in the same paragraph about her organism, her assay and her preferred statistics package. She keeps that paragraph in a text file just for the purpose and wonders whether the ritual is necessary.

Claude's memory addresses this. Memory is context that carries over from one chat to the next. When it is turned on, Claude writes down notes about what she tells it and brings those notes into the chats that follow, so details shared on Monday can inform Thursday's conversation. The condition matters: nothing is noted this way if memory is off. Claude also picks what goes into the notes, so she should read them occasionally in the memory section of Settings, where she can edit them too.